Depending on the customer, a podcast show-notes service is deployed on Google Cloud, on Microsoft Foundry, or against the Claude API directly. The developer wants declined requests retried on another model and hopes for a single compatibility list.

Client-side fallback does the retrying. It is SDK middleware that resends a refused request to the next model in a list. Four platforms share one set of models, in beta on the Messages API: the Claude API, Claude Models on Google Cloud (Anthropic managed), Claude Models on Google Cloud (Google managed), and Microsoft Foundry (hosted on Anthropic).

The twelve models are Claude Fable 5.2, 5.1, and 5; Claude Mythos 5.2, 5.1, and 5; Claude Opus 5.6, 5.5, and 5; Claude Sonnet 5.6 and 5.5; and Claude Haiku 5.5. Microsoft Foundry (hosted on Azure) has a shorter list, so confirm how each Foundry customer is hosted.